**Telling failures apart in TypeScript Agent SDK code**

A `catch` block around a message loop in the TypeScript Agent SDK (`@anthropic-ai/claude-agent-sdk`) cannot identify most failures by class. A Claude Code process that exits, or one that never launches, rejects the iteration with an error that carries no SDK class, so the message text is what identifies it, and the SDK's troubleshooting guide is keyed by message. Abort operations are the single exception. They have a dedicated class, the only error class in the typed API, declared as `class AbortError extends Error {}`.